**Our company root is already trusted everywhere internally. We run the Claude Enterprise MCP tunnel on Docker Compose, not Kubernetes, so is it safe to use as "Your own CA" there?**

It isn't safe on either platform. The "Your own CA" option places the private key of the certificate authority (CA) inside the deployment. On Docker Compose, anybody with read access to `data/` can read that key, and on Kubernetes the same holds for anybody who can read the namespace's Secrets. Handing over the company CA would expose its key to all of those people.

Keep the company CA out of the deployment entirely. In a new, empty directory, generate a separate CA that serves this one tunnel, then add it to the tunnel with an Owner.